**Knowing when an MCP list is finished**

A Model Context Protocol (MCP) client may receive a list spread over several responses or delivered without pagination, and under specification version 2026-07-28 it SHOULD be able to handle either flow. To decide when to stop requesting pages, it checks whether the response still offers a continuation token. The signal that it SHOULD read as the end of results is the absence of the `nextCursor` field; an empty string there is still a valid cursor.